**In the Claude Cookbook's legal summarization test, did the simple prompt hold up against the fancier ones?**

It came last by mean score. In the recorded Promptfoo run in "Summarization with Claude" (August 7, 2024), which used the older models Claude 3.5 Sonnet and Claude 3 Haiku, the three prompts finished in the same order for both models:

| Prompt | Claude 3.5 Sonnet | Claude 3 Haiku |
|---|---|---|
| `summarize_long_document` | about 1.48 | about 1.52 |
| `guided_legal_summary` | 1.33 | about 1.44 |
| `basic_summarize` | about 1.09 | about 1.42 |

The gap between the top and bottom prompt was much wider for Claude 3.5 Sonnet than for Claude 3 Haiku, where `basic_summarize` trailed `guided_legal_summary` only slightly.